Two architects review drawings over an ordinary Zoom call, and the picture is crisp. A colleague joins late, switches on her camera, and suddenly everyone looks softer.

The cause is a participant cap on Group HD, the high-definition feature of Zoom Meetings. The HD video resolution guide in the partner-built Zoom plugin for Claude (anthropics/knowledge-work-plugins repository) states that Group HD allows at most 2 video participants, and that the number is 2 at both 720p and 1080p. Once a third participant turns video on, quality reverts to standard definition.

To keep the sharp picture, the architects can ask the third person to leave her camera off. This rule belongs to the Zoom Meetings product, and the guide notes that it does not describe the SDK.